**What makes hook-driven worktree creation succeed or fail**

An isolated Claude Code session needs a directory to work in, and when a hook handles worktree creation, that directory's path has to come back from the hook. No path, or a hook failure, means an error and no worktree. Allow or block decisions play no part here, and neither do the `continue` and `systemMessage` fields, both of which are thrown away. Claude Code acts on two things from a WorktreeCreate hook: its success and the returned path.